# Review of a proposed Windows allowlist for Claude Desktop on third-party (3P)

An administrator submitted this plan for devices that use the standard Windows installer:

```
1. AppLocker: path rule for the current claude.exe
2. Endpoint security: file hash rules for claude-ssh-askpass.exe and claude-ssh-broker.exe
3. claude-make-data-folder.exe: leave blocked, allow after rollout
```

**Item 1: change requested.** `claude.exe` is the agent helper, the signed binary that runs chats, tasks, and Code sessions. Its path contains a 12-character `<build-id>` folder that is different for every build, so allow it by signing identity to survive updates. In AppLocker that means a publisher rule. Such rules match the publisher name, and Anthropic's October 2025 and October 2026 certificates share the name `Anthropic, PBC`.

**Item 2: change requested.** SSH remote sessions use three helper programs in the installed app's `resources` folder, and the plan omits `claude-ssh-proxy.exe`. Hash rules are also the wrong tool, since the path and the file hash both change with each update. Trust the publisher `Anthropic, PBC`. If the software matches certificates, export the certificate from the programs' signatures and verify its SHA-1 thumbprint against Anthropic's listed certificates first.

**Item 3: change requested.** Claude Desktop 7.37095.0 or later runs `claude-make-data-folder.exe` on Windows 10 version 21H2 or later and on Windows Server 2022, except with the Microsoft Store package. It creates the application-data directory for a user who has no data yet. The program is in `resources` and has the same publisher. When it is blocked, the app opens anyway and stores that user's data inside the app package, under `%LOCALAPPDATA%\Packages\Claude_pzs8sxrjxfjjc\`. Allowing the program afterward leaves the data where it is, so allow it before rollout.